**Worked example: the version history of one Claude Managed Agents agent**

An agent in Claude Managed Agents is created once and referenced by its ID from then on. This example follows one agent through a series of updates.

**Creation.** The new agent has `version` 1.

**First update.** A developer changes the system prompt and passes the current version as a concurrency guard:

```json
{"version": 1, "system": "Summarize open issues."}
```

The scalar `system` is replaced, every omitted field is preserved, and the configuration change mints version 2.

**A stale write.** A colleague sends an update that still carries `"version": 1`. The mismatch returns a 409. Had the colleague omitted `version`, the update would have applied unconditionally, with the last write winning.

**Clearing values.** The next update is this:

```json
{"version": 2, "skills": [], "metadata": {"team": null}}
```

The arrays `tools`, `mcp_servers` and `skills` are fully replaced, so `[]` (or `null`) clears the skills. The `metadata` field merges per key, so only the `team` key is deleted. This produces version 3. A `null` can also clear `system` or `description`, whereas `model` and `name` are mandatory.

**A no-op.** An update that changes nothing returns the existing version 3.

**Choosing a version.** A session that passes `agent` as a string gets the latest version. To run the earlier configuration, the session pins it:

```json
{"type":"agent","id":"agent_…","version":2}
```

A third form, `agent_with_overrides`, swaps fields for one session and leaves the agent and its version unchanged.

**Retirement.** Listing versions shows the full history. After archiving, the agent is read-only. Existing sessions keep running, but new sessions cannot reference it.